**Why to plan before clicking through the Verification Portal**

Once a company on Claude Platform links an organization, marks one as **Customer use**, or accepts the program's terms, it has no way to take that action back by itself. Planning therefore belongs ahead of the first prompt. Before accepting the terms in particular, the company should review what getting access changes for its linked organizations. These permanent-for-the-customer actions are part of finishing setup for Enterprise Frontier Safeguards (EFS), Anthropic's beta program.